Before her shift at a legal aid clinic, Rosa wants to gather everything she will need so that an evening session on her professor's old finals goes quickly. She plans to use the exam-forecast skill in the claude-for-legal law-student plugin, and its first step, intake, asks a fixed set of questions.

The skill asks which class is being forecast and how many past exams from this professor are available. It asks whether those exams come from the same course or from different courses by the same professor. It asks whether any are take-home, open-book or other format variants compared with the typical format of her upcoming exam. It also asks for the syllabus for her current class. If Rosa has fewer than 3 past exams, the skill flags the set as a thin sample.